**Q: Mythos as advisor on Claude Platform on AWS: yes or no? If not, what's supported?**

No Claude Mythos model is listed for the advisor there: not 5.2, 5.1, 5 or Preview. All four are listed on the Claude API, which is where the two platforms differ.

On Claude Platform on AWS, the advisor, a stronger model that an executor model consults mid-generation, is in beta for both the Messages API and Managed Agents with these models:

- Claude Fable 5.2, 5.1 and 5
- Claude Opus 5.6, 5.5, 5, 4.8, 4.7 and 4.6
- Claude Sonnet 5.6, 5.5, 5 and 4.6
- Claude Haiku 5.5 and 4.5

The executor and advisor still have to form a valid pair, or the API returns a `400 invalid_request_error`.